A partner at a small fund has spent two years writing checks to founders who build their products on AI. Several of them have asked whether the fund can help them get closer to the company behind Claude, and she wonders whether Anthropic works with investors like her in any organized way.

It does, through the Anthropic VC Partner Program. VC stands for venture capital, and the program is how Anthropic partners with venture capital firms that back fast-growing, AI-native startups. Anthropic invites a fund to apply if it is actively investing in founders building on AI and wants to connect its portfolio companies, meaning the startups it has invested in, with Claude. Her fund meets both descriptions, so her next step is to apply on the page at https://claude.com/contact-sales/vc-partner. Anthropic determines eligibility at its sole discretion.